**Q: Why did Claude Code ask for my approval before running one of my skills? I thought skills were just prompts.**

A skill is a reusable prompt-based workflow, and Claude Code executes it through the built-in `Skill` tool. That tool can stop and ask for your approval in certain cases. One case is a skill that sets any of these fields:

- `allowed-tools`
- `disallowed-tools`
- `hooks`

The other case is a skill that comes from an MCP server. Check whether the skill that triggered the prompt sets one of those three fields or was supplied by an MCP server. Either condition is enough for the `Skill` tool to be able to ask you before it runs the skill.